Zero data retention (ZDR) for Claude Code does not prevent an organization from moving Claude Design projects into Claude, but one step comes first: an Owner has to turn on artifacts. Anthropic's changelog entry dated December 1, 2026 attaches a warning to this. ZDR doesn't cover artifacts, and Claude Design lives inside Claude as an artifact type.